On the Enterprise plan, launching Claude Tag setup for a single Slack workspace leaves that workspace's enable switch on. An admin who wants Claude Tag (Claude in Slack channels) to answer only in approved channels has to clear that On setting, along with any that a channel carries, before enabling the approved channels. Clicking the link beneath the scope's enable switch, labeled `Use inherited setting`, does it. The other route is to open `Advanced` and use `Claude Tag version`. Either way the workspace or channel ends up on `Inherit`.